**Wiring Approve and Reject buttons to a Python backend. What should each button call?**

*I already store the session ID and the ID of the paused tool-use event from Claude Managed Agents.*

Both buttons call `client.beta.sessions.events.send` in the Python SDK (Managed Agents is in beta). The session ID comes first, and the tool-use event ID goes in `tool_use_id`. Approve sends:

```python
client.beta.sessions.events.send(
    "sesn_011CZkZAtmR3yMPDzynEDxu7",
    events=[
        {
            "type": "user.tool_confirmation",
            "tool_use_id": "sevt_011CZkZbMpR8aS3Wtv5Yq2Ln",
            "result": "allow",
        },
    ],
)
```

Reject uses the identical method with `"result": "deny"` plus a `"deny_message"` string that explains the refusal to the agent, so a text box beside that button is useful. Show the buttons only for events whose `evaluated_permission` is `"ask"`; the API returns a 400 error for the rest.